**My streaming client times out on Claude Sonnet 5.6 when I use `display: "summarized"`. Did streaming get removed?**

Streaming still works; the timing of thinking summaries changed. With `display: "summarized"`, Claude Sonnet 5.5 sends each summary while the reasoning is still under way. Claude Sonnet 5.6 holds each summary until the reasoning has ended, and the rest of the response streams as before.

That leaves a wait that a client built for Claude Sonnet 5.5 may not expect. Two updates are needed on the client: show the user some sign of progress during the wait, and adjust your handling so that the wait doesn't trigger a timeout. The API raises no error for this difference, so test it directly.